**Zero data retention (ZDR) for Claude Code and the Claude Design move**

Zero data retention (ZDR) for Claude Code doesn't cover artifacts. That matters when leaving standalone Claude Design (claude.ai/design), because a project becomes an artifact when it moves to Claude. An organization with ZDR for Claude Code can move its projects once an owner turns on artifacts. If artifacts remain off, people should download their projects before the standalone version closes on December 14, 2026.